An engineering manager at an online retailer is preparing for a holiday rush in which product-question traffic to the Claude API is expected to climb sharply. Her team has patched together a queue that holds requests back, but she would prefer capacity arranged around the retailer's own volume, and she doesn't know whom at Anthropic to approach.

What she is describing is a custom rate limit, and organizations interested in one should contact Anthropic's Sales team. Ordinarily, a Claude API organization's rate limit depends on its usage tier, a level that climbs automatically from Tier 1 to Tier 4 as the organization reaches certain thresholds while using the API. Before reaching out to Sales, the manager can confirm the retailer's present tier at Settings > Limits.